Priya, a platform engineer, is scripting a check of the GitHub repositories her company's Claude Tag Bundle lets Claude touch, and she tried putting the team's nickname for the Bundle into the URL. The beta Get Bundle Repositories endpoint in the Claude API identifies a Bundle by its identifier instead. Its only path parameter is `bundle_id`, a string that begins with `capp_`, such as `capp_011CZkZjLP1cWxj5EtMmdgbq`. That value fills the placeholder in `GET /v1/organizations/claude_tag/bundles/{bundle_id}/repositories`:

```
GET /v1/organizations/claude_tag/bundles/capp_011CZkZjLP1cWxj5EtMmdgbq/repositories
```

A quick check in her script that the value starts with `capp_` catches the nickname mistake before any request goes out. The response then lists the repositories that this Bundle grants with write access and with read-only access.